**Q: First time using the Claude API. How am I charged, and where can I see how much a request used?**

Claude API calls are billed by the token, a piece of the text that models process. Every response from the Messages API includes a `usage` block that holds the exact token counts you're billed for. Here is an illustrative one, for a Claude Sonnet 5 call with 780 input tokens and 41 output tokens:

```json
"usage": {
  "input_tokens": 780,
  "output_tokens": 41
}
```

Input and output tokens have separate rates, each given per million tokens. A call's cost is its input tokens times the input rate, plus its output tokens times the output rate. Claude's pricing page lists the rates that apply today.